**My request got rejected after I sent back an enormous command output as a bash tool result. Whose job is it to shorten that?**

Yours. The Claude API leaves tool results untrimmed and rejects a request that is oversized. An application that uses the bash tool has to truncate large output before putting it in the `tool_result` block that goes back to Claude. This Python helper keeps the first 100 lines by default and appends the total line count:

```python
def truncate_output(output, max_lines=100):
    lines = output.split("\n")
    if len(lines) > max_lines:
        truncated = "\n".join(lines[:max_lines])
        return f"{truncated}\n\n... Output truncated ({len(lines)} total lines) ..."
    return output
```

Pass each command's output through it before you build the next request.